The Code Review Plugin from Anthropic's claude-plugins-official repository links its review findings to the code on GitHub. According to its README, the links must follow this exact format to render correctly:

```
https://github.com/owner/repo/blob/[full-sha]/path/file.ext#L[start]-L[end]
```

Three rules apply. The SHA, the hash that identifies the commit, must be the full one and not abbreviated. The link must use the `#L` notation. It must also include a line range with at least 1 line of context.